Before Claude can work with logs, security insights, alerts or dashboards in a Sumo Logic environment, the user needs a Sumo Logic account on which MCP Server access is turned on, and it is on by default. Authentication is supported through OAuth 2.0, with deployment-specific regional endpoints. These are the setup terms of the Sumo Logic plugin in the Claude marketplace.